**Q: Cleanup script ran twice by accident. The second pass 404'd with text ending "or it has already been deleted." Which calls say that?**

That wording comes from the Claude Compliance API delete endpoints for projects and project documents, both with type `not_found_error`:

```text
DELETE /v1/compliance/apps/projects/{project_id}
No project found with provided id, or it has already been deleted.

DELETE /v1/compliance/apps/projects/documents/{document_id}
No project document found with the provided id, or it has already been deleted.
```

The read endpoints phrase their 404s differently. A second pass over already deleted IDs explains what you saw, though an ID that never existed gets the same text. For projects there's one more possibility: the API doesn't return every project in the new projects experience. Branch on status and `error.type`, since messages might be reworded.